Every client write made after a backup started is thrown away when a self-hosted Claude Managed Agents deployment returns to that backup. For example, if the backup began on Monday morning and you go back to it on Wednesday, client writes from Monday morning onward are gone. Keeping the same release doesn't avoid this, and neither does doing it as a step in an upgrade rollback. This data loss is the main price of a database restore.